**Our nightly job calls `Agents.Create` on every run. A reviewer flagged it. Why?**

It's a C# worker using Claude Managed Agents (beta). At the top it creates an environment and an agent, then starts a session. I figured the agent disappears when the process exits.

**Answer.** It doesn't. Agents in Managed Agents are persistent: you create one once and refer to it by its ID from then on. The nightly job should only reference an agent that already exists.

If you have to create the agent and environment in code, move `client.Beta.Agents.Create` and `client.Beta.Environments.Create` into a setup step, and store the two IDs they return. The worker then loads those IDs and passes them as `Agent` and `EnvironmentID` to `client.Beta.Sessions.Create`. The recommended alternative is version-controlled definition files synced with `ant apply`.